**A cleanup step rewrites the bookmark**

Every string that passes through a real-estate platform's data pipeline is lowercased, including the value that marks where a transcript download left off. The next request fails, and Tomás is about to discard the work and download everything again.

The Claude Compliance API's response is a 400 `invalid_request_error` from a local session endpoint (local sessions run on users' machines):

```text
The page parameter is not a valid cursor for this request.
```

This message does not call for a restart. The recovery is to take the `next_page` value exactly as the previous response delivered it and send it as `page` to the endpoint and session that issued it. Tomás pulls the original value from the raw response and exempts it from lowercasing. On the messages endpoint he also keeps the same `order`. Restarting without `page` is the fix for a different body, the one saying that the cursor has expired.